No alert has reached the owner of a pet-sitting marketplace for days, and she suspects broken mail. Her sitter-matching agents run on a self-hosted Managed Agents server with risk detection, which reviews sessions and flags high-risk ones.

The first question is whether an email was due at all. Risk detection emails about flagged sessions only when a daily check finds new high-risk ones. A check that fails, or that reaches the spend limit, sends nothing. If a restart made a daily check fail, the email waits for the next daily check.

When an email really was due and is missing, her developer sends a test email. He then searches the server log for `risk detection email` and `refused some addresses`.